A system message inside `messages` can have one of two lifetimes in the Claude Messages API. In the first, the model gets the text at the same position on every request that contains the message. In the second, the model gets the text only until a `role: "user"` message appears later in the array. The field that selects between them is `clear_at`: `"never"` gives the first lifetime and applies when the field is omitted, and `"next_user_message"` gives the second. The second is the turn-scoped system message beta, which requires the header `mid-conversation-system-clear-at-2026-08-21`.